Net Debt is Total Debt − Cash & Equivalents, and FCF Conversion is free cash flow divided by EBITDA (FCF/EBITDA). Those two formulas sit alongside Net Debt / EBITDA, R&D and Capex each as a % of Revenue, four margins (Gross, EBITDA, FCF, Operating), three year-over-year growth rates (revenue, segment revenue, EPS) and each segment's share of consolidated total revenue. Together they make up the derived metrics computed in Step 3b of the S&P Global plugin's tear-sheet skill, published in Anthropic's anthropics/financial-services repository.